Intuit Developer, a plugin in the Claude marketplace, lists 12 tools, and two of them are QuickBooks API tools:

```
Intuit_quickbooks_api_search
Intuit_quickbooks_api_describe
```

These two carry the prefix `Intuit_quickbooks_api_`, while the other ten tool names begin with `Intuit_developer_`. The plugin's description counts API discovery and endpoint details among the onboarding steps it covers for a first QuickBooks API call.